**Unpinned MCP tool lists and testing for Claude Fable 5.2**

When an MCP server's tool list shifts between requests, Claude Fable 5.2 thinking blocks are affected as though the conversation had been edited, while Claude Fable 5.1 and Claude Opus 5.5 blocks are not. MCP connector users who haven't pinned the list therefore need a test run against `claude-fable-5-2` itself. That run comes on top of one against the current model, Claude Fable 5.1 or Claude Opus 5.5, which exposes history edits ahead of the production switch. Both runs use the test for prefix check failures, the failures that return 400 errors after mid-conversation edits.